@quickdesign/cli, the command-line interface for QuickDesign, is released under the MIT license, as its README states. The package, installed with `npm install -g @quickdesign/cli`, lets people and Claude Code agents generate AI images and videos, create ads and query competitor ads from a terminal.